Priyanka leads a team whose support bot has a router in front of several specialist subagents. She is about to run the single-agent-loop skill from Anthropic's single-agent-loop-kit repository, which moves such a system toward one agent loop in measured steps, and she wants to know what else her session should have ready.

The skill hands work to six commands wherever they do the job better than its own step files:

- `/claude-api build-eval` for eval sets
- `/claude-api hillclimb` for tuning against an eval
- `/claude-api prompt-audit` for instructions written for older models
- `/claude-api cost-optimize` for profiling spend
- `/skill-creator` for writing and auditing skills
- `/skill-doctor` for skill cost and usage

Checking for these before she starts tells her which parts will be handed off. The kit is a reference implementation and is not maintained.